**Q: I changed our Claude Desktop SSH allowlist, but the running remote sessions weren't ended. Bug?**

Probably not. After a change to `sshHostAllowlist`, the list of hosts allowed for SSH remote sessions, Claude Desktop ends nothing where it can't be sure of your list. Examples include these cases:

- You deleted the whole key.
- The list comes from a per-user Windows policy.
- The list comes from a configuration that the user applied locally.
- A Linux configuration file contains a key that the installed release doesn't know.

Removing only a jump host (bastion) from the list ends nothing either. Check the version too, because releases before Claude Desktop 19.28495.1 don't stop a session that is already running on a host.